The `tools` array of a Claude API request enables the server-side web search and web fetch tools through entries that have just two fields, `type` and `name`. The `type` carries the dated version, `web_search_20260318` or `web_fetch_20260318`, while the `name` is `web_search` or `web_fetch`. Web search lets Claude search the web, and web fetch lets it retrieve page content.

```json
{
  "tools": [
    { "type": "web_search_20260318", "name": "web_search" },
    { "type": "web_fetch_20260318", "name": "web_fetch" }
  ]
}
```